**Q: I just joined Anthropic and I'm preparing my first claude-code-playground entry. One item on the preflight list is a "probably" for me. Can I open the pull request and let reviewers sort it out?**

No, ask first. The CONTRIBUTING.md of anthropics/claude-code-playground tells staff to work through every item in `_template/PREFLIGHT.md`, and it sets the bar plainly: "If any item is not a clear yes, stop and ask before opening a pull request." A "probably" is not a clear yes, so the question has to be raised before the pull request exists. This is the second of four steps for adding an entry in the private source repository, coming after copying `_template/README.md` and before running the pre-flight scan locally.